In a wedding-planning assistant on Claude Opus 4.8, each couple's planning history lives in a message thread, which requests use through the Claude API's `thread` field. The designers propose two toggles that work mid-conversation: one to show or hide reasoning, and one to switch reasoning on or off.

Only the first toggle fits. The `thinking` configuration is fixed for a message thread, apart from `display` and `block_binding`. The type, such as `"adaptive"` or `"disabled"`, has to be chosen up front, and Claude Opus 4.8 leaves thinking off when the field is absent.

The show-or-hide toggle can flip `display` between `"summarized"` and `"omitted"`:

```json
{"thinking": {"type": "adaptive", "display": "omitted"}}
```

The other exception, `block_binding`, belongs to preserved thinking and needs the `thinking-binding-controls-2026-08-01` beta.